Your client was streaming the reply to a continue request on a Claude message thread (beta server-stored conversation, header `message-threads-2026-08-12`) when the stream ended early, before `message_stop`. Try the small request first: repeat it unchanged, with the same `previous_message_id` and the same new messages. The retry may be refused with a 400, and then the fix is to rebuild the thread by sending your complete history in a new create request. The error codes that call for this replay are `thread_continue_in_flight` and `thread_already_continued`.